**Oldest first, largest pages: sorting Claude Academy enrollments**

An export that should begin with the least recently updated Claude Academy enrollments, in as few Admin API requests as possible, has to override three defaults. Pages normally hold 20 enrollments and can hold from 1 up to 1,000. Sorting normally follows the first-enrollment time, `created_at`, and can follow the last update instead. The direction is normally descending, `desc`. The parameters that control these are `limit`, `order_by` and `order`:

```
GET /v1/organizations/academy/enrollments?limit=1000&order_by=updated_at&order=asc
```